**Q: Best fix for the long-request `AnthropicError` in the TypeScript SDK? I only need the finished message, not the chunks.**

Stream it anyway, which is the recommended fix. The Anthropic TypeScript SDK throws that error for non-streaming Messages requests whose `max_tokens` exceeds 21,333. Streaming doesn't force you to handle events: call `client.messages.stream()`, then `finalMessage()` to get the complete message.

```typescript
import Anthropic from "@anthropic-ai/sdk";

const client = new Anthropic();

const stream = client.messages.stream({
  max_tokens: 30000,
  messages: [{ role: "user", content: "Write a detailed user manual for a bike." }],
  model: "claude-opus-5-6"
});
const message = await stream.finalMessage();
```

If you later want to read the events yourself, pass `stream: true` instead. Either route avoids the error.